Link the organization, pass over the form, finish setup: that is the whole sequence for a Claude customer that holds Anthropic's approval before a software vendor hands it a link. A company approved earlier that starts using a vendor's customer support tool, for instance, has no need to fill in the application for zero data retention or Enterprise Frontier Safeguards (beta) a second time. The linking happens after opening the vendor's link, which leads to Anthropic's Verification Portal.